**I only forward the rate-limit headers to Claude Code on 429 responses, since that's when they matter. Anything wrong with that?**

Yes, you're covering only half of their use. The upstream's `anthropic-ratelimit-unified-*` response headers should be forwarded unchanged on every response your gateway returns.

On successful responses, Claude Code reads them to show developers who signed in with claude.ai how much of their plan limits they have used. On a `429`, it reads them to distinguish a plan limit or spend cap from a temporary throttle. Your current rule supports the second purpose but withholds the data for the first, so extend the forwarding to successful responses as well.